**Q: Okay, I've got a vector query engine and a summary query engine for each document. How do I hand them to an agent so it can tell them apart?**

Wrap each engine in a LlamaIndex `QueryEngineTool` and give it a name and description through `ToolMetadata`. The Claude Cookbook recipe "Multi-document agents" (published March 2, 2024) does this in Python for every document, where `wiki_title` is that document's title:

```python
from llama_index.core.tools import QueryEngineTool, ToolMetadata

query_engine_tools = [
    QueryEngineTool(
        query_engine=vector_query_engine,
        metadata=ToolMetadata(
            name="vector_tool",
            description=(f"Useful for retrieving specific context from {wiki_title}"),
        ),
    ),
    QueryEngineTool(
        query_engine=summary_query_engine,
        metadata=ToolMetadata(
            name="summary_tool",
            description=(f"Useful for summarization questions related to {wiki_title}"),
        ),
    ),
]
```

`vector_tool` is described as the one for specific context, and `summary_tool` as the one for summarization. Both descriptions include the document's title.